**`cache_control` and toolsets that load as a unit**

`cache_control` sets a prompt caching breakpoint on the Claude API. With the browser use toolset or the computer use toolset, the field is written on the toolset entry, and the breakpoint lands after the toolset's definition:

```json
"cache_control": { "type": "ephemeral" }
```

The reason lies in how these toolsets load: their members arrive as one definition. A member's `configs` entry is consequently not a valid location, and the marker is not accepted there.